**List headers and cross-SDK consistency in the Anthropic TypeScript SDK**

The repository anthropics/anthropic-sdk-typescript holds `@anthropic-ai/sdk`, the official TypeScript SDK for the Claude API. Its contributor file, CLAUDE.md, includes a set of rules that all the Claude SDKs share, and several of them govern request headers.

Two headers carry a list of values: `anthropic-beta` and `x-stainless-helper`. In both, the values are joined with commas. For `x-stainless-helper`, contributors are told to merge values through the helper that already exists in the codebase.

The `anthropic-beta` header is filled in partly by the SDK itself. A method that belongs to a beta API adds that API's `anthropic-beta` value by default and joins it with whatever betas the caller passed. Hand-written helpers follow the same pattern: when a helper depends on a beta, it adds the value on its own and does not ask the caller to supply it.

The values of `x-stainless-helper` come with a different constraint. They are common to the other Claude SDKs, and telemetry matches on them, so CLAUDE.md forbids renaming one.

That rule is one case of a wider duty to match the other SDKs. According to CLAUDE.md, the duty extends to header semantics, to model-visible strings, and to the shapes of helpers. Its example of a helper shape is the accumulated stream, which returns the non-streaming `Message`. Client-side policies are included as well, where the TypeScript SDK has them, and the non-streaming `max_tokens`/timeout guard is the policy that the file names.